Should a Go client stop listening when a Claude Managed Agents session streams an error? No: work can stay open, so the client keeps streaming and leaves the exit to a terminated event or to an idle event whose stop reason is not `requires_action`. The error's text is read from `event.Error.Message`, on the type that the Anthropic Go SDK's beta API calls `anthropic.BetaManagedAgentsSessionErrorEvent`.

```go
events:
for stream.Next() {
    switch event := stream.Current().AsAny().(type) {
    case anthropic.BetaManagedAgentsSessionErrorEvent:
        fmt.Printf("\n[Error: %s]\n", event.Error.Message)
    case anthropic.BetaManagedAgentsSessionStatusIdleEvent:
        if event.StopReason.Type != "requires_action" {
            break events
        }
    case anthropic.BetaManagedAgentsSessionStatusTerminatedEvent:
        break events
    }
}
```